**Decision guide: will an OpenShell policy proposal be approved automatically?**

An agent in an NVIDIA OpenShell sandbox can predict what happens to its proposal for new network access by asking three questions, drawn from the OpenShell v0.1.2 policy advisor guide.

**1. Is the approval mode `auto`?** The setting `proposal_approval_mode` is `"manual"` by default. A reviewer opts in fleet-wide with `openshell settings set --global proposal_approval_mode auto`, or for one sandbox with `openshell settings set <name> proposal_approval_mode auto`. Running `openshell sandbox create --approval-mode auto` writes the same sandbox-scoped setting when the sandbox is created. A gateway-scope value overrides a sandbox-scope one. If the mode is `"manual"` or unset, the proposal chunk lands in `pending` for a human.

**2. Does the gateway's prover find anything?** It checks four categories: `link_local_reach`, `l7_bypass_credentialed`, `credential_reach_expansion` and `capability_expansion`. They carry no severity grade, and any one finding sends the chunk to `pending`. With zero findings under `auto`, the actor `system:auto` approves the chunk, `/wait` returns approved in about 1 second, and the `CONFIG:APPROVED` audit event records `auto=true`, `source=<mode>`, `prover_delta=empty` and `resolved_from=<gateway|sandbox>`. Typical cases are L7 (application-layer) rules against hosts with no credential in scope: public-content fetches from CDNs, schema URLs and public API discovery.

**3. If it escalated, does the host need a credentialed binary?** The guide notes that a public-content GET often does not. Switching to a different host, or removing the credential dependency, then makes the finding go away. Credentialed mutations are a different case, because they are supposed to escalate. The agent proposes the narrow rule and waits for review.